Web search is helpful when a user wants to steer Claude more. The user tells Claude generally what to search, and Claude handles the process of running the web searches and analyzing the results. This use comes in addition to web search's main role, which is answering straightforward factual queries such as a weather check or recent news headlines.